Reviewers who want to record an outcome for a particular message, in addition to the finding for the whole Safety Case, can do so in Enterprise Frontier Safeguards (beta). They add an entry to the response file sent to Anthropic; here the optional `policy_category`, which accompanies `violation`, is left off:

```json
{"item_id": "msg_01XFDUDYJgAACzvnptvVoYEL", "determination": "violation"}
```

Each `item_id` has to belong to the Safety Case and can be named just once, but unjudged messages need no entry. Such entries go in the `verdicts` list, which should be left out entirely, never set to `null`, when unused.